**Q: I finished my first action template for the email-agent demo in anthropics/claude-agent-sdk-demos and it worked on one sample email. What else should I do before calling it done?**

Two things are recommended by the demo's v2 actions design. A template is a TypeScript file exporting a `config` (metadata and a `parameterSchema`) and a `handler` (the async function that runs when the user clicks the action button).

Test the handler thoroughly, using both edge cases and real user data, so go beyond your single sample email.

Then document the parameter schema clearly, with examples. Schema properties can carry a description, as in this one:

```typescript
recipient: { type: "string", description: "Email recipient" }
```

The chat agent has to supply all required parameters according to that schema when it creates an action.